Gabriel likes tidy types. For his newsroom's Rust research bot, he has drafted a struct holding only the reply fields he displays. He plans to parse each reply into it and serialise it again when continuing the conversation.

That round trip loses data that the Anthropic Messages API needs. When an assistant turn is sent back on the next request, Claude requires the blocks it sent to return unchanged, including a thinking block's `signature`. Reserialising through a narrower type drops any field the type does not model.

The Rust version of the Model Context Protocol (MCP) tutorial "Build an MCP client" (docs version 2026-07-28) uses `claude-haiku-5-5`, which may think before answering. It deserialises replies into raw JSON values:

```rust
#[derive(Deserialize)]
struct MessagesResponse {
    content: Vec<Value>,
}
```

Here `Value` is `serde_json::Value`. Gabriel can read those blocks for display and send the originals back untouched.